**Proxies and the Manual mode review**

A proxy that an organization runs for Claude Desktop requests, for example in front of Amazon Bedrock Mantle, should pass each request through unchanged. In Claude Desktop 19.39161.1 or later, Manual mode sessions in the Claude tab ask the inference provider to review shell commands and sub-agents. If the proxy refuses requests that ask for the review, turns in the Claude tab can fail.